`delta.text` is the field to read for reply text in the Claude API's raw Server-Sent Events (SSE) stream. Take it from `content_block_delta` events whose `delta.type` is `text_delta`. The `content_block_start` event that comes before them declares `content_block.type` as `text`, but its `text` string is empty.

```
event: content_block_start
data: {"type":"content_block_start","index":0,"content_block":{"type":"text","text":""}}

event: content_block_delta
data: {"type":"content_block_delta","index":0,"delta":{"type":"text_delta","text":"Hello"}}
```

Here `delta.text` is `Hello`.